**Tagging @claude on a pull request**

Tagging @claude on a review comment, according to Anthropic's AI-native SDLC playbook, has Claude address the comment and push the fix, with the pull request (PR) thread recording both the request and the change. This fix loop runs through the claude-code-action, which operates in a team's own CI. In the managed Code Review service, commenting `@claude review` requests a fresh review instead. For PRs that Claude opened, teams wrap the loop in a custom slash command that sweeps unresolved comments and failing checks and pushes fixes until the PR is green and waiting only on code owner approval.